A consultant advising three clients on adopting Claude needs a different builder for each: a company that runs its sales on Salesforce, a brokerage with an aging trading system, and a business that prefers a European developer. She also wants to know how long each firm has existed.

Three Select partners on the Claude Service partners page match, going by their entries:

- 10K Advisors is a Claude and Salesforce consultancy founded in 2016.
- 28Stone Consulting, founded in 2011, builds custom software for capital markets and financial services, from electronic and hybrid trading platforms to legacy system modernization and migration.
- Accedia is a European AI and custom software development company founded in 2012, with clients across 20 countries on 5 continents.

She can pair them with her clients in that order. 28Stone names brokers among those it serves.